Two month-end close measures have a target of zero: tasks completed after their deadline, and restatements or corrections, which are errors found after close. Two more should be reduced over time, namely the business days from period end to hard close (the finalization of the financial statements) and the count of reconciling items requiring investigation. A fifth, the number of adjusting entries posted during management review after the soft close, when all journal entries have been finalized, should be minimized. These are the close metrics that the close-management skill in Anthropic's finance plugin says to track over time.